Someone who wants to carry out Hugging Face Hub operations with Claude can find a plugin for that purpose in the Claude plugin marketplace. It covers repo management, jobs, datasets, models, Spaces, discovery, and skill installation, and it performs these core Hub operations by way of the `hf` command-line interface (the `hf` CLI). That plugin is called Hugging Face Skills.